**Rewriting old turns on the client is no longer safe**

Deleting an old message to save space, or rewording the system prompt midway, changes what came before existing thinking blocks, and Claude Fable 5.2 and Claude Mythos 5.2 then treat those blocks as invalid. A Claude Fable 5.2 client avoids this by trimming context server-side, sending new instructions as `role: "system"` messages where its platform allows, and leaving `system` and `tools` exactly as they were when the session opened. The name for this discipline is append-only history.